**Q: I administer our Kubernetes cluster. What permissions does a Binder Gauntlet session need?**

Route B of Anthropic's Binder Gauntlet plugin, which runs binder design GPU steps as cluster jobs, needs one namespace and an identity scoped to it. That identity must create, get, list, watch and delete Jobs, Pods and PersistentVolumeClaims, read `pods/log` and use `pods/exec`, with nothing cluster-wide and no node access. The cluster README's example Role, bound to a user or service account, has roughly the right shape:

```yaml
kind: Role
apiVersion: rbac.authorization.k8s.io/v1
metadata: {name: binder-design, namespace: <your-namespace>}
rules:
  - {apiGroups: ["batch"], resources: ["jobs"], verbs: ["create", "get", "list", "watch", "patch", "delete"]}
  - {apiGroups: [""], resources: ["pods", "persistentvolumeclaims"], verbs: ["create", "get", "list", "watch", "patch", "delete"]}
  - {apiGroups: [""], resources: ["pods/log"], verbs: ["get"]}
  - {apiGroups: [""], resources: ["pods/exec"], verbs: ["create", "get"]}
```

The README calls this enough on a default cluster. Check it against your admission policies, because some sites also require quotas, priority classes or pod-security labels on the namespace.